Zapier for Customer Support, a Claude marketplace plugin for working support queues, can look up records about the customer in systems outside the help desk. Its listing names three: the customer's subscription in Recharge, the customer's shipment in ShipStation, and the customer's account in Vitally. These lookups sit alongside its ticket work in Zendesk, Freshdesk, Help Scout, Intercom and Front.